**Dreams: generally available yet? And through which API?**

Not generally available. Dreams are in research preview and work only with select Claude models. They are offered on the Claude API as part of the Managed Agents API. The feature runs an asynchronous job over an agent's memory store and its past session transcripts, and the result is a separate store with duplicates merged, stale entries replaced and new insights surfaced. You can request access at claude.com/form/claude-managed-agents. Before building on it, confirm that your model is among the supported ones, which include Claude Opus 5.6, Claude Sonnet 5.6 and Claude Haiku 5.5. In the Python SDK the calls live under `client.beta.dreams`.